Workload Identity Federation, which exchanges identity provider JWTs for short-lived Claude API access tokens, supports these providers in addition to AWS, Google Cloud and Microsoft Entra ID:

- **GitHub Actions:** CI workflows using the Actions OIDC token.
- **Kubernetes:** self-managed and on-premise clusters using projected service-account tokens.
- **Okta:** service applications using client-credentials flow.
- **SPIFFE:** JWT-SVIDs from SPIRE or another conformant issuer.
- **Idira Secure Workload Access:** SPIFFE JWT-SVIDs that it issues.